"Why won't this chain compile?" asks a programmer working on a theatre's rehearsal planner in Rust. Scripts sit on disk as PDFs, and he wants Claude to be able to read them. His code calls `content_type()` directly on the result of `Upload::from_path(...)`.

He has picked the right feature, the Files API in the Anthropic Rust SDK, but skipped a step. `Upload::from_path` is async and can fail, so it takes `.await?` first; `content_type()` is then called on the `Upload` that comes out. The finished `Upload` is passed to `client.files().upload(...)`, which is awaited as well:

```rust
use anthropic::Upload;

let upload = Upload::from_path("act-one.pdf").await?.content_type("application/pdf");
let file = client.files().upload(upload).await?;
```

An `anthropic::Upload` describes the file to send, and `file` is the result of sending it, with its identifier in `file.id`. No beta header is required for the call.